**Google Cloud (Google managed): Messages API URL**

Google Cloud (Google managed) takes a request to the beta Create a Message endpoint (Messages API) on the host `aiplatform.googleapis.com`:

```
https://aiplatform.googleapis.com/v1/projects/$ANTHROPIC_VERTEX_PROJECT_ID/locations/global/publishers/anthropic/models/claude-opus-5-5:rawPredict
```

The project ID is read from `$ANTHROPIC_VERTEX_PROJECT_ID`. The model ID, `claude-opus-5-5`, follows `publishers/anthropic/models/` and comes right before `:rawPredict`. The example's JSON body contains no `model` field.